Duplicate resources are the problem that shapes how the Anthropic Go SDK repeats certain create calls. Resending is safe only when the Claude API has not processed the original, and the SDK recognizes two such cases: being rate limited with a 429 Too Many Requests response, and failing to connect so that nothing was sent. Errors that most methods retry, such as a timeout or a 5xx server error, are returned to the caller instead. This limited policy applies to some create methods, with `client.Beta.Agents.New()` as an example.